The engineering lead at a wholesale supplier is planning an agent that places orders on vendor websites. She wants it limited to certain addresses and files, and she wants a say before it proceeds. She needs to know how much of this her team must build.

With the browser use and computer use classes in Anthropic's Python and TypeScript SDKs, announced in beta on October 7, 2026, the developer writes only the part specific to their setup. The SDK handles three jobs. It runs the tool loop, it applies the URL and file policies that the developer sets for the browser, and it calls the developer's approval callback, a function the developer supplies for approvals.

Her team therefore writes the methods that drive its own browser automation, sets the URL and file policies, and provides the callback. The loop itself comes from the SDK.